The Plugins API for Claude Enterprise handles inventory and management, and it has two boundaries worth knowing. First, it does not report usage: figures on which plugins and skills members use, and how often, come from the Analytics APIs. Second, its inventory omits the plugins that Anthropic publishes. Usage of those Anthropic-published plugins is still visible, because the Analytics APIs report it.